An internal scheduling app stopped authenticating at lunchtime, right after a teammate said he was "tidying up credentials." Mei-Ling, on call, needs to see whether the old credential was switched off before a new one existed.

The Claude Compliance API activity feed has a pair of activity types for OAuth app client secrets, the credentials an app authenticates with. `platform_oauth_app_client_secret_created` records that a secret was created, so the app can authenticate with it. `platform_oauth_app_client_secret_revoked` records that a secret was revoked, so the app can no longer authenticate with it. She requests both:

```
GET /v1/compliance/activities?activity_types[]=platform_oauth_app_client_secret_created&activity_types[]=platform_oauth_app_client_secret_revoked
```

Matching the records on `oauth_app_id` and comparing their `created_at` values, where present, shows her the order in which the rotation happened.